Diego launched `claude` from `packages/web/` to fix a form. Halfway through, he realizes that the bug lives in a validation helper in `packages/shared/`. Claude Code, started from a subdirectory, has file access to that subtree only until more is granted, so Diego has been copying the helper's code into the chat and pasting the edits back by hand.

He can stop doing that. The `--add-dir` flag, or the `additionalDirectories` setting, lets Claude read and edit a sibling package from the same session. Granting `packages/shared/` through either one means Claude can change the helper and the form together.

The same two options also reach beyond the monorepo. If Diego's fix later requires an edit in a different repository, `--add-dir` or `additionalDirectories` gives Claude read and edit access to that repository without a second session.